Two kinds of documents pass through a pub trivia app built in Go: question packs that are used for a twenty-minute round, and league rules that apply for half a year. The developer wants each document sent to Claude to lapse on its own schedule.

A Files API upload in the Claude API Go SDK takes its lifetime from `ExpiresInSeconds`, and neither duration fits the allowed range. The value is a whole number of seconds, no lower than 3,600 (1 hour) and no higher than 7,776,000 (90 days). The shortest choice for a question pack is therefore `anthropic.Int(3600)`, and the rules can't be given a six-month expiry.

Counting starts when the file is uploaded, so a pack uploaded at noon with 3,600 seconds expires at one o'clock. The setting can't be changed later and doesn't guarantee deletion. `client.Files` needs SDK 1.65.0 or later and no beta header.